**Q: I've always treated Haiku as off-limits for anything that needs real reasoning. Our deployment is very price-sensitive but not trivial. Should I rule out Claude Haiku 5.5?**

Keep it on the list. Cost-sensitive deployments that need strong reasoning are one of the example use cases for Claude Haiku 5.5.

It's the suggested starting model whenever you need the lowest latency and price. Beyond your case, that covers real-time applications, high-volume intelligent processing, and subagent tasks.

To find out whether it handles your workload, implement with Claude Haiku 5.5, test the use case thoroughly, and evaluate the results against your requirements. Upgrade only if you find a specific capability gap.